If a Claude Managed Agents (beta) session is expected to leave deliverables in `/mnt/session/outputs/`, where the Files API captures them from a cloud sandbox, the agent needs a means of creating files. An agent whose toolset has both file-creating options turned off cannot produce those outputs. The requirement is met by enabling `write`, or alternatively by enabling `bash`.